The cost forecast for a greeting-card copywriting service has a line that lowers the monthly estimate. Asked about it, the developer explains that he read about a credit connected with fallbacks and assumed it would come along. The service runs Claude Fable 5.2 on Amazon Bedrock.

The feature he read about is fallback credit, and it should not be assumed for this setup. Anthropic's docs list neither Claude Fable 5.2 nor Claude Mythos 5.2 on Bedrock for fallback credit, so switching between the two models would not rescue the line.

He should remove the reduction and forecast the Bedrock deployment without it. Other assumptions in the plan deserve the same review, because Bedrock serves these two models on the `bedrock-runtime` endpoint only. That endpoint's page lists what it lacks, and Bedrock's overall feature statuses don't settle what the models support.